A trauma-informed professional considering a job answering crisis calls asks herself whether the role will exist once the employer has adopted AI. For RAINN, which runs the National Sexual Assault Hotline and uses Claude across its operations, CTO William Bondurant gave a direct answer to Anthropic: "We are not going to replace our victim services staff with AI." He said RAINN will use AI to automate and to get a person to a human being "quicker, faster, and better." His reason was the hotline's record. It had been around for 32 years at the time of the interview, and what made it work, he said, is that a trained person answers when someone finds the courage to call. "The role of the technology is to clear the path between the survivor and that human being."